**Q: What details should go in a Claude Cookbooks bug report?**

Include four things. The issue guidelines of the anthropics/claude-cookbooks repository, in `.github/ISSUE_GUIDELINES.md`, say a good bug report contains the specific file or notebook affected, the steps to reproduce the issue, the expected versus actual behavior, and your environment, meaning your Python version and operating system.

For a notebook that fails partway through, you would name the notebook, list what you did up to the failure, describe what you expected to see next to what actually happened, and state which Python version and OS you were using.